**We run a large fleet of automated Agent SDK processes across many machines and users, and they barely share any prompt cache. What can we change?**

Move the auto memory location out of the system prompt. In Claude Code, the system prompt embeds the auto memory paths, which is one reason the cache is effectively scoped to a single machine and directory. The cache matches the start of each request (the prefix) exactly, and the system prompt comes first, so a differing path there makes everything after it miss.

Relocating it improves caching across users and machines for Agent SDK callers. The API's limits remain: caches are isolated between organizations, and on some providers between workspaces, and sharing requires the same model, speed, and prefix.